**Showing users where an answer came from**

A developer who supplies documents to Claude, for example through Google Cloud's Vertex AI, often wants users to see the precise place in those documents that an answer rests on. Displaying that location makes the application more transparent and gives users grounds to trust it. Claude's feature for this purpose is called citations.